Every week, the team behind a language tutoring app polishes the wording of its quiz tool's description. Students keep chats open for days, so each deploy lands in the middle of live conversations. The app calls Claude without the `inline-tools-2026-09-15` beta header, and the developer is hunting for a message block that updates the wording in place.

No such block exists without that beta. Only `inline-tools-2026-09-15` allows a `tool_addition` block to carry a replacement definition; otherwise nothing in `messages[]` can change a tool under the same name. Editing the entry in `tools[]` is costly too, since it restarts the prompt cache and invalidates earlier thinking blocks.

The approach for this app is to freeze each tool's text for the life of a conversation. Running chats keep sending the definition they began with, and the new wording goes out only in new conversations.